Gather three things, beyond the general Claude Tag API prerequisites, before automating a Claude Tag Bundle's GitHub repositories. You need to say which Bundle you mean, which is its `capp_` ID. Any repository being added must sit in a connected GitHub organization where Claude's GitHub App reaches it. Finally, you need permission: reading the lists takes the `read:claude_tag` scope and changing them takes `write:claude_tag`, both on an Enterprise Admin API key stored in `ANTHROPIC_API_KEY`. The API is a beta limited to Claude Enterprise organizations.